A research assistant has a folder of 28 graphics for a new stock report and wants to confirm that nothing essential is absent. The Task 5 (Report Assembly) checklist of the initiating-coverage skill, in Anthropic's financial-services repository, verifies that 25-35 chart files from Task 4 exist, are accessible and can be opened, and that a chart index has been created. Four charts are mandatory: revenue by product as a stacked area chart, revenue by geography as a stacked bar chart, DCF (discounted cash flow) sensitivity as a heatmap, and a valuation football field. Her count of 28 is within range, but a missing heatmap or index would still fail. If any verification fails, the skill says to stop and complete the missing task first.